**Q: My TRES pricing lookup came back as `prices: {}`. So that token simply can't be priced, right?**

Not necessarily. TRES Finance pricing queries return the empty object `prices: {}` when no price data is available, which is common for obscure, delisted or DeFi-wrapped tokens. When the default comes back empty, the tres-cost-basis skill in the TRES Finance plugin for Claude Code tells Claude to set the request's `apiSource` field to `COINMARKETCAP`, `CRYPTO_COMPARE`, `REGULAR_FLOW`, `COINBASE`, `BINANCE` and `KRAKEN`, in that order:

```json
{
  "requests": [
    { "assetClass": "4272", "currencies": ["USD"], "timestamp": "2020-11-24T09:01:26Z", "apiSource": "COINMARKETCAP" }
  ]
}
```

If all of them return empty, Claude is told to inform you and ask for a manual price, suggesting an approximate value when it knows the token (for example, BUSD-pegged tokens ≈ $1.00).